A freelance DevOps consultant is writing a setup checklist for clients who want AI agents on their GitHub pull requests. He wants the first step to catch any account setting that rules the agents out, so that nobody plans a rollout that can't happen.

For Claude Ship, announced in beta on November 23, 2026, Anthropic names two groups of settings. The agents aren't available to organizations with zero data retention, the HIPAA configuration, or customer-managed encryption keys. The second limit is narrower: organizations with FERPA or Access Transparency settings can't start Claude Approvals, the agent that applies a team's written approval policy. His checklist therefore asks about five settings. Any of the first three excludes the agents, and either of the last two blocks Claude Approvals from starting.